When an administrator edits the model list for Claude Desktop 3P users, or adds a workspace folder where Claude can write, the running app can take the change with no restart. The same holds for switching off Design or Slides. The new model list or folder is delayed, though, whenever a separate change requires a relaunch, and it then arrives with that relaunch. This behavior belongs to apps managed by the Enterprise Admin Console on Claude Desktop 20.12914.0 or later.